Leaving `messages` untouched and repeating the request is the recovery for one specific failure in a Python manual tool loop on the Claude API. Ordinarily a bad tool call gets an error `tool_result` that names its `tool_use_id`. Here that is impossible, because the failure happens while the stream is being iterated and the `tool_use` block never finishes, so no ID is available. The loop uses `continue` to try the turn again, up to a fixed number of retries. The cause is completely unparseable tool JSON under eager input streaming, which the Python SDK signals by raising `ValueError`.